Students use a course-seat watcher that has Claude, on `claude-sonnet-5`, check registration pages. Its developer catches every failure in one handler and retries blindly, yet a timed-out page and a rejected request keep needing opposite fixes.

The browser use tool (`browser_toolset_20260801`) produces two separate kinds of error. An execution failure happens inside the executor, the application code that drives the browser. The executor reports it to Claude as a `tool_result` with `is_error: true`, explanatory text, and `"toolset_name": "browser"`, and the model reads that text and adapts. A request error happens earlier: the Claude API finds the toolset entry or a member block malformed and returns `invalid_request_error` before Claude runs, so the model never sees it.

The handler should therefore be split. Timeouts and stale element references go back into the conversation as error results, while an `invalid_request_error` means correcting what the application sent.